Five principles guide Claude while it helps a developer implement a feature. Progress is tracked throughout with TodoWrite. Code should be simple and elegant, meaning readable, maintainable and architecturally sound. Existing patterns in the code are to be understood before any action is taken, the files that launched agents point out are to be read, and clarifying questions are to be asked. These are the Core Principles in the prompt of `/feature-dev`, the Feature Development Plugin's command in the GitHub repository anthropics/claude-plugins-official.